A support team lead at a telehealth provider says her agents waste minutes describing where a field is: "third box down, on the left." She wants them to mark the field on the patient's screen instead, without the patient marking things too. The quick start in the Form Completion Assistant guide of the partner-built Zoom plugin, in Anthropic's knowledge-work-plugins repository, sets up the Zoom Cobrowse SDK this way. Annotation means marking up the shared page, and two settings control who may do it. The guide sets `allowAgentAnnotation: true` so the agent can highlight fields, and sets `allowCustomerAnnotation: false`. Both go in the `settings` object that is later passed to `ZoomCobrowseSDK.init`.

```javascript
const settings = {
  allowAgentAnnotation: true,     // Agent can highlight fields
  allowCustomerAnnotation: false,
  piiMask: {
    maskType: "custom_input",
    maskCssSelectors: ".pii-mask"  // Hide sensitive fields
  }
};
```